**Where does the `ekey_` ID come from? Cloud KMS never gave me one.**

*Setting up Enterprise Frontier Safeguards for Claude models on Google Cloud, using Python. All I have is the key's path.*

That ID comes from Anthropic when you register the key through the Admin API. For Enterprise Frontier Safeguards (EFS, in beta, which Google Cloud calls Preview), grant the EFS key service access to the key first, then pass the key's full name with the provider type `gcp` in the Python SDK:

```python
import anthropic

client = anthropic.Anthropic()

external_key = client.organization.external_keys.create(
    display_name="efs-google-cloud-us",
    provider_config={
        "type": "gcp",
        "key_name": "projects/KEY_PROJECT_ID/locations/LOCATION/keyRings/KEY_RING/cryptoKeys/KEY",
    },
)

print(external_key.id)
```

Save the printed ID, which starts with `ekey_`, for the data controls call. Sign in with `ant auth login --profile admin --admin` and export its token beforehand, since a Console Admin API key can't save keys.